**Can I model the evaluation types and reason codes as closed enums and throw on anything else?**

Don't throw. A client that reads Claude Managed Agents tool-use events (`agent.tool_use`, `agent.mcp_tool_use`, `agent.custom_tool_use`) should tolerate an `evaluation.type` or `reason_code` that it doesn't recognize. The `evaluation.type` field names the permission policy behind an outcome, with values such as `always_allow`, `always_ask` and `auto`. The `reason_code` accompanies `ask` and `deny` outcomes under `auto`, with values such as `high_risk` and `indeterminate`. Handle those known values explicitly, then add a default branch so that an unfamiliar value doesn't stop your event processing. The top-level `evaluated_permission` field separately gives the outcome as `"allow"`, `"ask"` or `"deny"`.